**Q: I switch between models a lot in Claude Code and want a different auto-compact window for one of them. Is the top-level setting my only option?**

You can set it per model from Claude Code v2.1.288 onward. Add `autoCompactWindow` to that model's entry in `modelSettings`, the key that stores per-model preferences. It accepts a token count of `100000` or more, or `"auto"` for the window tuned for the model:

```json
{
  "modelSettings": {
    "claude-opus-5-5": {
      "autoCompactWindow": "auto"
    }
  }
}
```

The `/autocompact` command saves its value in the same place. For the model named in the entry, Opus 5.5 here, this value takes precedence over a top-level `autoCompactWindow` in the same settings file.